The `Context` argument in the Python SDK for the Model Context Protocol (MCP) is the channel through which a server's tool sends logging and progress notifications. It is provided to tool functions automatically, and it has methods for communicating back to the client while the tool executes. The two key methods are `context.info()` for log messages and `context.report_progress()` for progress updates, as in these lines from the body of an async tool function:

```python
await context.info("About to do research...")
await context.report_progress(20, 100)
```